**My Claude Code SubagentStop hook reads the subagent's report from `last_assistant_message`, but for some subagents I only get a short sign-off or nothing. Where's the report?**

On Claude Code v2.1.271 or later, a subagent that runs with the `SubagentHandback` tool hands over its report by calling that tool before it stops. For such subagents, `last_assistant_message` contains just the closing text, if there is any, and that text is not the delivered report.

The report is the `message` input of the `SubagentHandback` call. To capture it, add a `PreToolUse` or `PostToolUse` hook matched on `SubagentHandback` and read `tool_input.message` from that hook's input.